**Can I warm the prompt cache with a free token count?**

*I already mark my prompt with `cache_control` blocks. If I send that to Claude's token counting endpoint, does it cache the prefix for my real request?*

It doesn't. Prompt caching, which reuses prompt prefixes to cut cost and latency on repeated prompts, happens only when you actually create a message. The token counting endpoint (`messages/count_tokens`) produces its estimate with no caching logic involved. You are allowed to leave the `cache_control` blocks in the counting request, so there's no need to remove them first, but they trigger no caching there. Read the returned `input_tokens` as an estimate of input size that was computed independently of the cache.